A server restart finishes the administrator's preparation for developers who log in from a terminal to a self-hosted Claude Managed Agents server. Two things come before it. The identity provider gets a new native application, also described as "public". The settings file then gets an addition inside the existing entry for that provider under `auth.issuers`, which names the application and the scopes to use at login. The added fields are `login_client_id` and `login_scopes`, as in `login_client_id: 0oa1b2c3d4e5f6g7h8i9` and `login_scopes: [openid, cma-server.access]`.